**Surely the Anthropic SDK would complain if both an old API key and federation settings were present? Ours runs quietly, so I assume we're federated.**

Silence proves nothing here. `ANTHROPIC_API_KEY` ranks above the Workload Identity Federation tiers in the SDK's credential precedence, so a forgotten key silently overrides federation (authentication with short-lived tokens from your identity provider). Such keys can linger in a container environment, a CI secret or a shell profile. To see which credential source won, run the CLI command from inside the workload:

```bash
ant auth status
```

SDK debug logs give you the same information. If the API key is the winner, unset it everywhere the workload runs and check again.